Did the database refuse the server's credentials, or did a live connection drop? On the self-hosted Claude Managed Agents Compose stack, `docker compose logs -f cma-server` answers that question, and a log showing neither event means you should check whether the server can reach the database at all. Both failures, including a login rejected for a wrong password, surface in the `not_ready` readiness answer as the `database` check with the state `failed`.